"What does the server have to provide, and what does the Unity app need before a user joins?" A backend engineer asks this while supporting a team that is building a virtual museum tour with Zoom video.

The credentials check in the Video SDK Unity runbook, part of the partner-built Zoom plugin in Anthropic's knowledge-work-plugins repository, names three requirements for a Zoom Video SDK Unity integration. The Video SDK app credentials, the SDK Key and Secret, are stored server-side. The session token, a JWT (JSON Web Token), is generated by the backend. The session fields `sessionName`, `userName` and role type are resolved before the join.

Getting these right matters because the same runbook traces a join that fails immediately to an invalid or expired token or to a session field mismatch.